A `400` comes back from an Anthropic-hosted Claude in Microsoft Foundry deployment when a request carries the ID of a user profile from your Claude API organization and the organization link isn't in place yet. That link joins the organization that holds the Foundry resource to the one that creates the profiles, and your Anthropic account team confirms it. With the link established, send the ID in the `anthropic-user-profile-id` header.